**Q: We're setting up Anthropic's oncall-kit. Does it look at whether our alerts are any good, or only at how we fixed incidents?**

It grades the alerts too. In Phase 1 (Mine), the kit's `oncall-setup` skill has Claude draft an alert-coverage report from the mined incidents, looking for three signatures:

- **Coverage gaps:** a human noticed the incident and no alert fired. Claude proposes a new rule, such as one that "would have caught INC-311, INC-322".
- **Late alerts:** the alert fired long after observable onset. The proposal is a tightened threshold or window, with the onset evidence.
- **Noise:** a rule fired repeatedly with no incident. The proposal is retirement or a raised threshold.

Every item carries provenance. The proposals are drafts for humans to review at the phase's gate, and none is installed in that phase.